**Handling testimony whose exact words can't be found**

Sometimes a deposition outline needs to refer to earlier testimony whose precise wording isn't at hand. The answer is an attributed paraphrase with no quotation marks, tagged with something like `[verify against record — Tr. p. __]`, together with the placeholder `[verify exact quote — record cite pending]`. Each `[verify exact quote]` then has to be flagged in the reviewer note, and the missing words are never supplied by invention. These are Claude's instructions under the deposition-prep skill in Anthropic's litigation-legal plugin.